Changes to thinking parameters invalidate the messages level of the Claude API prompt cache on every model. Whether more is lost depends on the model. The cache is ordered `tools` → `system` → `messages`, and on models that render the thinking configuration ahead of the tools and system prompt, the tool and system caches are invalidated as well.